**Q: When, if ever, does a run of a Claude Code cloud scheduled task show up in the remote session list?**

It can show up when the run belongs to a project in the new projects experience. That is the exception to a broader gap in the Compliance API: the remote session list, which Claude Enterprise organizations use to enumerate sessions in the cloud, does not return most runs of Claude Code cloud scheduled tasks. If you write export logic, allow for project-linked Claude Code runs appearing in the results, and don't take their presence as a sign that other Claude Code scheduled runs are covered. One related rule: when a user deletes a project in the new projects experience, the sessions of its conversation and threads are deleted with it.